**Should I put a GitHub token in the prompt so the agent can push?** I'm new to self-hosted Claude Managed Agents, and I assumed the agent has to hold credentials to clone and push.

No, the agent doesn't need to hold it. You supply the access token when you attach the repository to the session, and it never enters the sandbox where the agent works. Git traffic from the session passes through your self-hosted Claude Managed Agents server, which relays it to the Git host and adds the token in transit. There is a second boundary as well: a session can use only the Git hosts that you have allowed, which you list under `git.allowed_hostnames` in the server's settings file.